Teams that can expose a public endpoint, and that care about web scalability, have a matching option when they connect Claude-based ticket routing to their support system. Letting the ticket system trigger the routing service through webhook events is more web-scalable than fetching tickets on a schedule, and the public endpoint is what it demands in return. This webhook-driven option is the push-based approach, while the scheduled one is known as pull-based.